**Conversation at the whiteboard: can our setup use outcomes?**

**Tomás:** I want our research agent to keep revising a report until it meets our standard, without me steering each round.

**Hana:** Claude Managed Agents has outcomes for that. You describe what "done" looks like and how quality is measured in a rubric, and the agent self-evaluates and iterates until the outcome is met.

**Tomás:** Do I have to stand up a second agent as the judge?

**Hana:** No. The harness provisions a grader, the component that checks the artifact against your rubric, as soon as you define the outcome. It works in a separate context window, which keeps the main agent's implementation choices from swaying it.

**Tomás:** We run on AWS.

**Hana:** Claude Platform on AWS is supported, along with the Claude API and Claude Models on Google Cloud (Anthropic managed). It is beta on all three, with the header `managed-agents-2026-04-01`.

**Tomás:** Our agent uses claude-sonnet-4-6.

**Hana:** That one is supported, and so are the other Sonnet models claude-sonnet-5, claude-sonnet-5-5 and claude-sonnet-5-6. For Haiku there are claude-haiku-4-5-20251001 and claude-haiku-5-5. Opus has seven: claude-opus-4-5-20251101, claude-opus-4-6, claude-opus-4-7, claude-opus-4-8, claude-opus-5, claude-opus-5-5 and claude-opus-5-6. Fable covers claude-fable-5, claude-fable-5-1 and claude-fable-5-2, and Mythos covers claude-mythos-preview, claude-mythos-5, claude-mythos-5-1 and claude-mythos-5-2.

**Tomás:** What happens to the transcript when the work ends?

**Hana:** It stays until you delete it, because sessions are stateful resources. The feature is not eligible for zero data retention (ZDR), apart from self-hosted Managed Agents under Legacy ZDR.